Keep both accounts is the option in Claude that leaves a personal account active when its owner joins a Team or Enterprise organization. The personal account is the one a person signed up for on their own; the organization account comes with the organization's plan. The two can share an email address, and clicking your initials or name in the lower left corner switches between them. Nothing changes with this choice, and the move can still be started later from Settings > Account. The option to postpone does not apply if an admin has claimed the account.